**Decision guide: does your Claude plan include the Design, Slides and Docs templates?**

On September 16, 2026, Anthropic announced in beta that you can ask Claude for a design, a deck or a document from any conversation or from the Artifacts tab, then revise the result with Claude's help or by editing it yourself. The templates for Claude Design, Claude Slides and Claude Docs depend on your plan. The questions below reflect availability as announced on that date.

**Are you on the Free plan?** You have Artifacts, because Artifacts are on every plan, Free included. The Design, Slides and Docs templates are in beta on paid plans, so that beta does not cover Free.

**Are you on Pro, Max, Ultra or Team?** All three templates are on by default for these four plans. Nobody has to enable them first.

**Are you on Enterprise?** Enterprise is a paid plan covered by the beta, but there the three templates start out off. They stay off until an Owner turns them on, and the Owner turns on each one. Having one template enabled does not show that the other two are.

In summary form:

- Free: Artifacts, without the beta templates.
- Pro, Max, Ultra, Team: Artifacts, with the beta templates on by default.
- Enterprise: Artifacts, with each beta template off until an Owner enables it.